The docx skill is a real-world example in Anthropic's guide "How to create Skills" (November 19, 2025). Its SKILL.md opens with frontmatter, a header block of three fields: name, description and license.

```yaml
name: docx
description: "Comprehensive document creation, editing, and analysis with support for tracked changes, comments, formatting preservation, and text extraction. When Claude needs to work with professional documents (.docx files) for: (1) Creating new documents, (2) Modifying or editing content, (3) Working with tracked changes, (4) Adding comments, or any other document tasks"
license: Proprietary. LICENSE.txt has complete terms
```

The description states capabilities first and then lists the situations that should trigger the skill.